"How many steps is this going to be?" asks the lead developer of a crossword-hint app. Her team already holds its own encryption key in a cloud key service and wants its Claude Platform workspace protected by that key, set up from a script.

The feature is a customer-managed encryption key (CMEK), and on Claude Platform the Admin API sets one up with three calls in a fixed order:

1. Create the external key, which registers the cloud key.
2. Validate the external key.
3. Attach the key to a workspace, which can't be undone.

Before scripting, she should confirm which product her organization uses. These three calls are not the procedure for Claude Enterprise, Claude Platform on AWS, or Claude Models on Google Cloud (Anthropic managed). Each of those has its own CMEK setup steps to follow.